`workflow_run_id` reaches a Claude Managed Agents (beta) client on `workflow_run.created`, the event that introduces a new dynamic workflow run in a multiagent session. The value starts with `wrun_`. Three descriptive fields travel with it: the run's `name`, its `description`, and `phases`, the list of phases that the workflow declares. This event establishes which run exists and what it is called. The run's state is reported separately, by the status event that follows.